**Threat model: what if the serving path hands you a wrong key?**

*System:* the Access Transparency transparency log (beta), read through the Compliance API. Checkpoints, the signed notes that commit to the log's entries, come from that API, and so does the key list at `GET /v1/compliance/transparency_log/keys`.

*Threat:* a verifier that accepts whatever the key list contains depends on one path for both the signature and the means of checking it.

*Mitigation:* Anthropic keeps a table of published key fingerprints outside the API, where the serving path cannot alter it. Compare any key you hold with that table, whether you saved it from an earlier `GET /keys` response or your tooling pins it. A key with no row is illegitimate even when the endpoint returns it.

*Current signing key:*

| Key hash | Algorithm | Signing since | SHA-256 fingerprint |
| --- | --- | --- | --- |
| `1dff5fe4` | `ecdsa_p256_sha256` | 2026-08-17 | `1dff5fe420d49743fe444a04fc17f818eea856699dec2ebbc24df15602c74a58` |

The key hash is just the first 4 bytes of the fingerprint and serves as a selector, so compare all 64 hex digits.

*Could a real key be missing from the table?* A planned new key is announced there 30 days or more before it signs its first checkpoint, and in a planned rotation `log_keys` shows it during the same period. Old keys do not vanish either: retired keys remain in the table with their service dates.

*Response when a check fails:* the rule is the same for every key. A checkpoint that does not pass the signature check is a verification failure, and it goes to your Anthropic account representative or to Anthropic support at https://support.claude.com.